**We're bumping into our Claude API input token limit. How much headroom could prompt caching realistically buy before we need higher limits?**

That depends on your cache hit rate, since the default input tokens per minute (ITPM) limit ignores tokens read from the cache. Suppose your limit is 2,000,000 ITPM and 80 percent of your input comes from cache hits. You could then process 10,000,000 total input tokens each minute: 2M uncached, which fills the limit, plus 8M cached, which doesn't count. Your rate limit stays the same throughout.

Cached tokens still cost money. They're billed at the cache read rate, which is a fraction of the base input price and varies from model to model.